**I thought that changing something nested in a request union meant rebuilding the whole union. Is that right for the Anthropic Go SDK?**

Rebuilding isn't needed. A request union is a struct with one `Of`-prefixed field per variant, and it has methods for reaching its subproperties. Each method returns a pointer to the value if that value is present, so you can check for nil and then change it through the pointer.

Take an illustrative `animal` union with `OfCat` and `OfDog` variants, where the cat has an owner with an address:

```go
if address := animal.GetOwner().GetAddress(); address != nil {
	address.ZipCode = 94304
}
```

Keep the nil check, since you get a usable pointer only when the value is present.